**Retention setting for stopped sandboxes in `cma-values.yaml`**

`dispatcher.retentionDays` is a sandbox chart value for self-hosted Claude Managed Agents on Kubernetes that handles sessions nobody archives. Once a session's sandbox has been stopped for the number of days given, the dispatcher (which assigns sandbox pods to sessions) can delete that session's `/workspace` volume. The chart ships with `0`, which switches the feature off. The count includes days a sandbox spent stopped before the value existed, so the first deletions can come within about 5 minutes of applying it.